The Tres Finance presync report is an XLSX file showing how an organization's current ERP rules map transactions to accounts. It contains two sheets, one named `Chart of Accounts Summary` and the other `raw_data`. The `tres-erp-rule-suggestions` skill in the TRES Finance plugin for Claude Code singles out six key columns for Claude's analysis: `Is Well Configured?`, `COA Mapping Rule`, `Chart of Account Name`, `Line Amount Type`, `Debit` and `Credit`.